**`cache_read_input_tokens` in Claude Commerce Agents**

`cache_read_input_tokens` is the value to read when confirming that prompt caching works in Anthropic's commerce-agents repository. It is available in two places: the `turn_complete` event that closes a turn, and the line that each model call writes to its runtime's logger. A value of zero on a second turn indicates that the prompt prefix changed between turns.